A crossword-publishing app drafts clues with Claude during its release job on GitHub Actions. The editor-developer wants main-branch deploys to get short-lived access, with no key saved in the repository.

A Workload Identity Federation (WIF) federation rule does this by letting matching JWTs from an issuer act as a service account. With an `org:admin` OAuth token in `ANTHROPIC_AUTH_TOKEN`, the Python SDK creates it:

```python
client = anthropic.Anthropic()

rule = client.organization.federation.rules.create(
    name="gha-deploy",
    issuer_id="fdis_01ABCDEFabcdef0123456789XY",
    match={
        "subject_prefix": "repo:my-org/my-repo:ref:refs/heads/main",
        "claims": {"repository_owner": "my-org"},
    },
    target={
        "type": "service_account",
        "service_account_id": "svac_01ABCDEFabcdef0123456789XY",
    },
    workspace_id="wrkspc_01JwQvzr7rXLA5AGx3HKfFUJ",
    oauth_scope="workspace:developer",
    token_lifetime_seconds=600,
)
```

`match` selects the repository's main branch and checks the owner claim. `issuer_id` points to the registered GitHub Actions issuer, `target` to the service account, and `workspace_id` enables the rule in that workspace. The scope is `workspace:developer`, and the token lifetime is 600 seconds.